**Design note: thinking and effort when routing across Claude models**

*Context.* Our service sends some requests to Claude Mythos 5.1 and others to cheaper models through the Claude API. Older parts of the design assumed extended thinking, the manual `budget_tokens` mode found on earlier Claude models.

*Thinking mode.* Claude Mythos 5.1 uses adaptive thinking instead. Under adaptive thinking the model itself decides how much to think, and the effort parameter steers that decision. The mode is always on for Claude Mythos 5.1, so effort is the control we plan around.

*Defaults differ by route.* With effort unset on the Claude API, each model falls back to its own default.

- Claude Mythos 5.1 defaults to `high`.
- Claude Opus 5.6, at $4 input and $20 output per million tokens, defaults to `medium` with adaptive thinking always on.
- Claude Sonnet 5.6, at $2 and $10, has the same `medium` default and always-on adaptive thinking.
- Claude Haiku 5.5, priced from $0.10 and $0.50, defaults to `medium` and supports adaptive thinking.

Rerouting a request from Claude Mythos 5.1 to any of the other three therefore lowers the default effort from `high` to `medium`. We will set effort explicitly so that comparisons between routes use a known value.

*What stays constant.* All four models offer a 1M-token context window and 128K max output on the synchronous Messages API.

*What else changes.* The reliable knowledge cutoff is October 2026 for Claude Opus 5.6 and Claude Sonnet 5.6, and June 2026 for Claude Haiku 5.5 and Claude Mythos 5.1.